**Identity team moved our provider's `iss` claim to HTTPS ahead of the upgrade from 0.17.0. Now self-hosted Claude Managed Agents rejects everyone from that provider. Why?**

The provider's `iss` claim and the running release's `issuer_url` no longer match, and for as long as they differ, the server refuses every token from that provider. Those two values have to change at the same moment.

Update `issuer_url` on the release that is running now so that it matches the new claim. Then put that same `issuer_url` in the new release's settings. Also confirm the two steps that should have come first: every caller keeps the same subject at the HTTPS address, and rules in your other services that match the issuer's URL include the HTTPS URL.